Marisol builds a multiplayer training simulation in Unity and wants players to see and hear each other inside the scene using Zoom's video technology. Her first question is where the documentation lives.

The partner-built Zoom plugin for Claude, kept in the anthropics/knowledge-work-plugins repository, answers this in the Unity Reference Map inside its Video SDK skill. That file lists two anchors for the Zoom Video SDK for Unity:

- Integration docs: https://developers.zoom.us/docs/video-sdk/unity/
- API reference index: https://marketplacefront.zoom.us/sdk/custom/unity/index.html

The two sit on different hosts, so Marisol bookmarks both. She opens the developers.zoom.us address to read about integrating the SDK and the marketplacefront.zoom.us address when she needs the API reference. The plugin is meant to route people to the right Zoom references without making them read the whole doc tree first.